The serverless function behind a tender-response writer is cut off well before an hour, yet the bids that Claude writes take a long time. The developer has been splitting each bid into chapter prompts by hand.

Resumable Messages remove that workaround. In this Claude API beta (header `resumption-2026-10-08`), the API can pause a turn at the server timeout and return a resumption token, and a later request continues from where Claude stopped. If a request can't run for 60 minutes, shorten the server timeout so that the turn pauses sooner.

Such a stop is reported as `server_timeout`. Resume only if `stop_details.resumption` has the type `available`, since a token isn't guaranteed. If the client limits the time of a whole request, set that timeout to the server timeout or higher. Each resuming request counts the earlier output as input, which adds cost.